**Questions and answers about adopting CData Connect AI with Claude**

*How long does connecting a data source take?*
The Claude marketplace listing for CData Connect AI says that setup takes minutes, and it applies that estimate to any source.

*Does trying it cost anything?*
According to the listing, users can get started free.

*Which controls does the listing describe?*
It names enterprise security, granular permissions, and complete audit trails. The listing offers these three as the way the platform ensures trusted boundaries.

*Which tools come with it?*
CData Connect AI is a managed platform for MCP, the Model Context Protocol, and its marketplace page lists twelve tools, which are the operations its server exposes to Claude. Two are named `queryData` and `execData`. The other ten are `getCatalogs`, `getSchemas`, `getTables`, `getColumns`, `getIndexes`, `getPrimaryKeys`, `getImportedKeys`, `getExportedKeys`, `getProcedures` and `getProcedureParameters`.

*What does the listing say sets the platform apart?*
It claims that Connect AI is the only managed MCP platform built with semantic intelligence. By the listing's account, this intelligence understands both the metadata of a customer's data and how data relates across systems, and it exists to support multi-source analysis, where several systems contribute to one piece of analysis.